**Q: Isn't a Wolfram Alpha tool for Claude only good for math?**

Math is only one of three kinds of questions in the Claude Cookbook recipe "Using the Wolfram Alpha LLM API as a tool with Claude" (April 3, 2024). The recipe defines a tool named `wolfram_alpha` with the Anthropic Python SDK, sets the model to `claude-haiku-5-5`, and runs these examples:

1. General knowledge: the 5 largest countries in the world by population.
2. Mathematics: the square root of 1764.
3. Scientific data: the distance between Earth and Mars.

These match the description that the recipe gives Claude for the tool:

```python
"description": "A tool that allows querying the Wolfram Alpha knowledge base. Useful for mathematical calculations, scientific data, and general knowledge questions.",
```

The same tool, with its one `search_query` parameter, handled all three questions.